`-workspace-claim-size` sets the size of each session's `/workspace` claim on the direct path of `cma-dispatcher` (anthropics/anthropic-cli), but the flag does not tell a restarted dispatcher whether an older Sandbox has a claim. It may have been set to `0` after that Sandbox was created, so the dispatcher reads the answer from the stored Sandbox. A Sandbox stored with a workspace claim is kept even when no handoff was recorded on it, because its volume may already hold a turn's files whose record never landed.